**Using the Python SDK for Managed Agents dreams. Do I have to pass beta headers by hand?**

You don't. The Claude SDK attaches the correct beta header on each call: `dreaming-2026-04-21` for dream endpoints, `managed-agents-2026-04-01` for sessions, and `agent-memory-2026-07-22` for memory stores. Dreams are the research-preview jobs that produce a reorganized memory store from an existing store and past sessions. Neither of these Python calls specifies a header, although they need different ones:

```python
dream = client.beta.dreams.retrieve(dream.id)

session = client.beta.sessions.create(
    agent=agent_id,
    environment_id=environment_id,
    resources=[
        {"type": "memory_store", "memory_store_id": output_store_id},
    ],
)
```

Here `output_store_id` is the ID of the memory store that the dream produced.